**What changes when Claude moves from your app to an outside website**

Two extra safeguards apply when Claude works on an external site in Claude Desktop's Code tab. You may see a permission card asking you to approve a new site before Claude uses it. Write actions on the page also pass through auto mode's safety classifiers if the session has auto mode available, although Bypass permissions mode on Claude Code v2.1.345 or later can skip this step. The tools themselves don't change: Claude reads and operates external pages with the tools it uses for verifying your app in the Browser pane.